**Citations that appear without prompting for them**

Claude attaches a citation by itself at each point where its answer draws on a retrieved document, even though the user's question never asked for one. A store's app can forward "How do I return an order?" exactly as the customer typed it, with no added request to name sources. The behavior depends on how the documents are sent through the Claude API: each one must be a `search_result` block with `"citations": {"enabled": True}` (Python).